**Freshness reminders in the Legal Builder Hub plugin**

The Legal Builder Hub plugin, in the anthropics/claude-for-legal GitHub repository, helps lawyers find and install community skills, which are skills that other lawyers have built and shared. Some of these skills bundle reference material such as regulations, statutes or procedural templates. The plugin's cold-start-interview skill therefore tells Claude to ask how long such material should be trusted before the user is reminded to verify that it is still current. This question comes after the allowlist and deployment-context questions and before the five questions that build the practice profile.

Users can give one number or a separate answer for each content category. A single number applies to regulatory content, and the other categories keep their defaults. Every answer must take the form `N days`, `N months` or `N years`, where N is a positive integer no greater than 120. Claude is told to reject free-form prose and ask again.

The defaults, with the skill's own rationale, are these:

| Content category | Max age before reminder | Rationale |
|---|---|---|
| regulatory | 6 months | Regulators update frequently; enforcement priorities shift |
| procedural | 12 months | Court rules and procedures change slower |
| stylistic | 24 months | House style, formatting templates |
| unknown | 3 months | A skill that doesn't declare freshness is treated cautiously |

Two limits apply under the policy that the interview writes into the profile. One is the skill's own `last_verified` + `freshness_window`, and the other is the user's threshold for the category. When either has passed, whichever is tighter, the plugin's skill-installer surfaces a warning before running the skill.